When upgrading to Claude Opus 4.8, one setting deserves deliberate experimentation, because it is likely to matter more here than on any prior Opus model. It governs how much intelligence Claude applies relative to token spend, trading capability for speed and lower cost. That setting is the effort parameter, and its available levels for this model are `low`, `medium`, `high`, `xhigh`, and `max`.